Hours posted against a work order are sometimes only the routing standard rather than what the job took. The backflush check flags such actuals `probable_standard`, and they then rank above first principles but below a geometry-derived estimate, displayed with their `confidence_reason` and with a note if the echoed standard comes from a superseded routing. Only setup and run hours from closed production work orders for that part and operation, carrying `actuals_confidence: recorded` and listed by work order, count as rung 2 on the hours ladder of `quote-build`, a skill in Anthropic's Claude for Manufacturing plugin.